**`clientInfo` and `serverInfo` in MCP**

`io.modelcontextprotocol/clientInfo` and `io.modelcontextprotocol/serverInfo` are the keys with which the two sides of a Model Context Protocol (MCP) exchange identify themselves. Specification revision 2026-07-28 established their use through SEP-2575. Clients SHOULD include `io.modelcontextprotocol/clientInfo` on each request, and servers SHOULD include `io.modelcontextprotocol/serverInfo` in the `_meta` of each result. Both rules are stated at the SHOULD level, not as MUST requirements.